**Questions from a team that uses Claude on Amazon Bedrock and wants to offer ZDR**

*We have never had an Anthropic organization. Can we still offer zero data retention (ZDR) to our end customers?*
Ask your Anthropic account team whether you can, and whether any earlier terms apply. Name the AWS accounts involved and say which serve Claude Fable, then wait for a reply before opting in one that does. As for the organization, your admin creates a free Verification Portal account at https://portal.anthropic.com ahead of the access request, selecting **Company or organization**. Your user profiles will go there.

*We do have an organization, with Legacy ZDR. Is there a side effect?*
Yes, if it also serves end customers on Claude Platform. Accepting the terms activates ZDR there for all workspaces without 30-day retention, so split that traffic first.

*Where does the console request start?*
Open **Trusted access programs** in the Amazon Bedrock console. On **Zero Data Retention for Platforms**, the sequence is **Request access**, **Generate token**, copy the token, **Continue to Anthropic**. Paste it in the portal and click **Continue**.

*What if linking fails?*
An expired 10-minute window means requesting access in AWS again. So does a link to another organization that holds your user profiles; sign in to that one. For a link to any other organization, or missing terms, contact the account team.

*How do we know opt-in worked?*
In the CLI, `aws bedrock get-trusted-access-program` shows `eligible` beforehand. After `aws bedrock put-trusted-access-program-account-enrollment` with `--opt-in enabled`, look for the status `enabled`. Both take `--program-identifier anthropic-zdr-platform --region us-east-1`. In the console, click **Opt in** on the card, then again to confirm.